Someone on a Pro, Max, or Ultra individual paid plan can have code checked for vulnerabilities automatically, and so can an individual or an enterprise with a pay-as-you-go API Console account. All of them are covered because every Claude Code user has access to automated security reviews, both as the on-demand `/security-review` command and as pull request review through GitHub Actions.